# Worked example: a variance analysis skill in Claude Cowork

An analyst runs variance analysis again and again and wants Claude to handle it her way. She decides to build a skill, a folder of files and resources that teaches Claude one kind of work. Building it with Claude is the fastest method.

**Opening the conversation.** She starts a new conversation, selects Cowork because the option appears, and writes:

> I want to build a skill for variance analysis. Walk me through what you need to know.

**Answering the questions.** Claude asks about four things, and she answers each as specifically as she can:

- *What should the skill do?* She describes the analysis she runs.
- *When should it trigger?* Whenever variance analysis is the task.
- *What does good output look like?* She points at real prior outputs and real examples of the work.
- *What resources should inform it?* She points at the real template she uses.

**Handling the calculation.** The variance calculation should come out the same way on every run, which makes it a fit for a script. Scripts are small pieces of code that Claude can run for parts of a process that need this consistency. Structured comparisons, chart formatters and doc reformatters are other examples.

**Receiving the skill.** She ends up with a skill folder, ready to install. It holds SKILL.md, the instructions file, together with any assets (raw materials), references (models of good work) and scripts that the skill needs. Once she installs it, it is listed in her skills.

**Using it.** Later she asks for variance analysis inside a finance project, and the skill shows up, just as it does in her default Cowork session. Skills work the same way in every conversation, project conversations included.